**Rolling out new instructions to live conversations**

An application has many open chats on Claude Opus 5.6, and its developer wants the model to follow a new rule. The rollout splits in two. Conversations started from now on get the updated system prompt. Existing ones keep their original system prompt and receive the rule as a new message. Rewriting the system prompt of an ongoing conversation is the path to avoid, because the request can come back with a 400 error after failing the Claude API's prefix check.